The chatbot in the Claude Platform use-case guide titled "Customer support agent" has three capabilities. It answers questions about products. It stays on topic. It generates quotes through tool use, meaning that Claude requests a call to a quote generation API and passes along the details collected from the customer. Car insurance supplies the worked example, so the product questions concern coverage and the quotes are insurance quotes.